Three header files and one macro open the full Linux bot program that the Zoom plugin in anthropics/knowledge-work-plugins gives for the Zoom Video SDK. The C++ file includes `zoom_video_sdk_api.h` first, `zoom_video_sdk_interface.h` second and `zoom_video_sdk_delegate_interface.h` third. On a line of its own below those includes, written without a semicolon, stands the macro `USING_ZOOM_VIDEO_SDK_NAMESPACE`.